Authorization for a non-human identity in an Anthropic organization is held by the things that point to that identity, namely federation rules. The identity itself is only a name paired with an organization. In the public beta Anthropic Terraform provider (`anthropics/anthropic`), this pure identity is called a service account and is managed through the `anthropic_service_account` resource.